The certificate option of an MCP tunnel in Claude Enterprise is changed by replacement. An install is one deployment of the tunnel stack, set up with Helm or Docker Compose. To move to a different certificate option, you set up a second install that uses the new option and remove the first install, the one that was already running. The first install normally stays in place until the second one is ready.